Elif, a build engineer, doesn't want Claude spending context on compiled bundles or copied-in libraries. She does want it to be able to look at which files a build produced and to step into the output folder.

`Read` deny rules in Claude Code, which block Claude from opening matching files, can do both if the patterns are written carefully. She commits this `.claude/settings.json`:

```json
{
  "permissions": {
    "deny": [
      "Read(./**/dist/**/*)",
      "Read(./**/build/**/*)",
      "Read(./**/*.generated.*)",
      "Read(./**/vendor/**/*)"
    ]
  }
}
```

The three directory patterns end in `/**/*` and not `/**`. That ending covers everything inside the directory but leaves out the directory itself, so Claude can still list it or change into it, for example with `ls dist` or `cd build`. The remaining pattern blocks files with `.generated.` in their names.